# Design note: a version history view for Managed Agents on Amazon Bedrock

**Goal.** An internal dashboard shows every version of a selected agent, together with the model that each version names. The data comes from the beta List Agent Versions endpoint of the Claude API on Amazon Bedrock, `GET /anthropic/v1/agents/{agent_id}/versions`.

**Input.** The view needs one value from the user, the agent's ID. It goes into `agent_id`, a string and the endpoint's sole path parameter.

**Page size.** The dashboard sends `limit=100`, the largest value that the optional `limit` query parameter allows. Leaving `limit` out would give pages of at most 20 results and therefore more requests for a long history.

**Paging.** The first request has no `page` parameter, which is optional. Each later request sets `page` to the string that the previous response returned in `next_page`. That string is an opaque cursor, so the dashboard stores and forwards it unchanged and never builds or parses one. The loop ends on either of two signals that no results remain: `next_page` is null, or `next_page` is omitted.

**Model column.** In Anthropic's example response, an agent version describes its model with a nested object:

```json
"model": {
  "id": "us.anthropic.claude-sonnet-5-5"
}
```

The column therefore reads `model.id` and does not treat `model` as text.

**Null handling.** The same example shows `archived_at` and `resource_arn` with null values. The dashboard's parser accepts null for both fields and renders an empty cell.